Every model, every request: once the arrangement is in effect for a Claude Platform workspace, Anthropic doesn't retain the prompts and responses of that workspace's Messages API traffic, and Sealed Safety Data (prompts, responses and model reasoning, encrypted in Anthropic's format) is written to storage that the organization owns. Models that don't require data retention are treated the same way as those that do. Data that features keep for themselves, Files API uploads for example, is outside the coverage. This workspace-wide behavior belongs to Enterprise Frontier Safeguards (EFS), which is in beta.